**Attention, Clay and Day.ai**

Attention, Clay and Day.ai are sales and go-to-market products in the Powered by Claude directory on claude.com. Attention is an AI-powered sales agent platform that automates post-call activities and scores conversations and opportunities, and its agents handle updates to the CRM (customer relationship management system). Clay is a GTM (go-to-market) development environment built around AI-powered data enrichment and automated workflows. Day.ai is an AI-native CRM that combines a meeting assistant, CRM and knowledge base in a single solution.